**I've got my MCP App open in the panel beside the chat, and I'd love a second button that blows it up to fill the whole chat area. I called `requestDisplayMode` with `fullscreen` again, it answered `fullscreen`, and nothing moved. Bug?**

No, that is the expected result. On the web and in Claude Desktop, Claude reports the display mode `fullscreen` for two places: the side panel next to the conversation, and full screen, where the view fills the chat area. When a view that already sits in the side panel requests `fullscreen`, the MCP Apps SDK call returns `mode` as `fullscreen` and the view stays in the side panel. A matching `mode` therefore doesn't prove that the view moved. You can hide your expand button whenever the host context's `displayMode` is already `fullscreen`.